**Our C# Anthropic client points at a custom `BaseUrl` with some extra headers. A helper calls `WithOptions` without touching auth. Must it copy those settings over by hand?**

It doesn't need to on the C# SDK v13 (API version `2026-10-21`). `WithOptions` takes a modifier and produces a copy of the client. When the modifier passes no credential, the copy keeps three things from the original: its credential, `BaseUrl` and `ExtraHeaders`. That applies even when the modifier returns a new `ClientOptions` instead of editing the existing one. If the modifier does pass a credential, it replaces the client's credential, whichever kind that was; the cloud platform clients differ in that they ignore an `ApiKey` or `AuthToken` set this way.